**Q: I'm new to this. I want to send Claude pictures and PDFs from TypeScript, ideally as links. Did the Anthropic TypeScript SDK get all of that at once?**

It came in three steps in the Anthropic TypeScript SDK (`anthropic-sdk-typescript`):

- Version 0.15.0 (2024-03-04) added support for image inputs in messages.
- Version 0.31.0 (2024-11-01) added PDF support, along with message token counting.
- Version 0.38.0 (2025-02-27) added URL source blocks for images and PDFs, which point to the file by URL.

Since you want links, 0.38.0 is the release that matters, and it covered both images and PDFs. Versions before it had image inputs from 0.15.0 onward and PDFs from 0.31.0 onward, but not URL source blocks.